`/imessage:access` is the skill command that manages access in the Claude Code iMessage plugin. Run with no arguments, it prints the current state: the policy, the allowlist, pending pairings and enabled groups. Its `allow` form adds a handle (a sender's phone number or Apple ID email) to the allowlist, and its `remove` form takes one off.

```
/imessage:access
/imessage:access allow +15551234567
/imessage:access remove +15551234567
```